**Can Claude Code keep checking my CI every few minutes while I work on something else?**

Yes. Inside an open Claude Code session, the `/loop` command repeats a prompt on an interval. You give it the interval and then the prompt:

```text
/loop 15m check CI on this branch, and if it's red pull the failing job's log, fix it and push
```

Every 15 minutes, Claude checks CI for the branch, and when the build is red it pulls the failing job's log, fixes the problem and pushes.

One caution applies. A `/loop` run doesn't start a fresh conversation. Each repetition is another turn in the same session, so don't leave a loop going in a conversation that is already long.